A bicycle retailer offers two remote Model Context Protocol (MCP) servers, one for repair bookings and one for stock checks. Its webmaster, Iris, wants a crawler or IDE extension that knows only the domain name to find both.

SEP-2127 (created 2026-01-21) handles this with an AI Catalog, which links to or embeds MCP Server Cards, the static documents describing remote servers. For automated domain-level discovery, the catalog can be published at `/.well-known/ai-catalog.json`:

```
https://bikes.example.com/.well-known/ai-catalog.json
```

The `.well-known` URI pattern is an established IETF standard (RFC 8615), also used by OAuth 2.0 Authorization Server Metadata (RFC 8414). The location is predictable, requires no prior knowledge of server configuration, and is familiar to web developers. It also works with standard HTTP infrastructure, so Iris can serve the file through her existing caches, CDN and load balancers.